**I look after the credentials for our Claude Managed Agents setup, not the agents themselves. Did the May 6, 2026 update have anything for me?**

Two items touched vaults, where Managed Agents credentials are kept for authentication. First, background refresh became supported for vault credentials of type `mcp_oauth`. That was the only credential type named, so don't assume the change covered others.

Second, webhooks for Claude Managed Agents became supported, and their event types included vault lifecycle events as well as session lifecycle events. For someone in your role, that meant a webhook subscription could report on vaults too, rather than on sessions alone.